**Getting the strictest lock value from any managed source**

By default, some `allowManaged*Only` lock effects in Claude Code, such as the hooks lock, depend on being set in the winning managed source. An administrator can instead have each lock resolve to the most restrictive value that any managed source sets, by opting in with `managedSourcesBehavior` set to `"merge"`. Another arrangement narrows the lookup: Claude Code may read the locks solely from the output of a helper that supplies managed settings, which is the case on fleets that use `policyHelper`.